**Quick sanity check: fetching and deleting a Zoom meeting summary use the same URL, only with different HTTP methods?**

Correct. In the Zoom Meetings API, `/meetings/{meetingId}/meeting_summary` handles one meeting or webinar summary: GET retrieves it (`Getameetingsummary`) and DELETE removes it (`Deletemeetingorwebinarsummary`). The Summaries tag has a third operation on a separate, plural path. `GET /meetings/meeting_summaries` lists an account's meeting or webinar summaries, with operation ID `Listmeetingsummaries`. Those three operations make up the whole Summaries tag in the Meetings reference of the Zoom plugin for Claude, found in anthropics/knowledge-work-plugins, and they are relative to `https://api.zoom.us/v2`.